"Which keys do I copy over?" asks a programmer at a veterinary scheduling service. She is rebuilding the hashed form of Anthropic's access records and has been guessing the field list from a few samples.

No guessing is needed. In the Access Transparency transparency log (beta), an append-only signed log served by the Compliance API, each event is stored as a leaf whose version fixes its fields. Version `0x01` has 11 fields, all required, and nothing optional:

- Nine plain values: `id`, `type`, `created_at`, `accessed_at`, `organization_id`, `organization_uuid`, `workspace_id`, `accessor_department`, `reason_code`
- `actor`, which nests `type` and `email_address`
- `resource_details`, which nests `type`, `id`, and `parent`

Samples mislead because the Activity Feed can omit a required field, and many access events carry no `resource_details`. A missing required field still appears in the leaf, as `null`.